# The AudioRawData Object in the Zoom Video SDK for Windows

Raw audio in the Zoom Video SDK for Windows reaches an application as a pointer to `AudioRawData`. The object holds PCM audio, meaning uncompressed samples, along with a description of their format. The Zoom plugin's raw audio capture guide, published in Anthropic's knowledge-work-plugins repository, documents four of its methods, which fall into two pairs.

The first pair gives access to the samples. `GetBuffer()` returns a `char*` that points to the PCM sample buffer. `GetBufferLen()` returns an `unsigned int`, the size of that buffer measured in bytes.

The second pair describes how to interpret those bytes. `GetSampleRate()` returns an `unsigned int` that is usually 32000. `GetChannelNum()` also returns an `unsigned int`, where a value of 1 indicates mono and 2 indicates stereo.

The sample rate matters again after capture, when the file is opened in FFmpeg or its player FFplay. Assuming 44100 Hz in place of 32000 Hz is a common error that the guide singles out, and the correction is to state the right rate, as in `ffplay -ar 32000`.

The same object type is used for sound that does not come from participants. When a screen is shared with audio, the sound of the shared content is delivered to its own callback, separately from participant audio:

```cpp
void onSharedAudioRawDataReceived(AudioRawData* data) override {
    char* buffer = data->GetBuffer();
    unsigned int length = data->GetBufferLen();
}
```